Can a model advise an executor that runs on the same model? With the advisor tool and Claude Fable 5.2, it can. The executor (the model receiving advice) accepts only two advisors: Claude Fable 5.2 itself and Claude Mythos 5.2 (`claude-mythos-5-2`). Because Claude Mythos 5.2 is limited to organizations verified through Anthropic's verification programs, an organization without that access uses one ID for both the executor and the advisor's `model`: `claude-fable-5-2`.